**Claude's edits have been accurate in my tests, so backups and input checks around the text editor tool feel like overkill. Can I skip them?**

Anthropic's guidance is to keep both. When implementing the Claude API's text editor tool, always create backups before allowing edits to important files, and validate all inputs to prevent unintended changes.

Your application runs the tool's commands against your local filesystem, so `str_replace`, `create` and `insert` calls change real files once you execute them. A backup taken beforehand lets you recover from a mistake. Validation covers everything in the call's `input`: `path` on every command, plus fields such as `old_str`, `new_str`, `file_text`, `insert_line` and `insert_text`. For `path`, check specifically for directory traversal before reading or writing.